The single-agent-loop skill in anthropics/single-agent-loop-kit, Anthropic's kit for moving subagents into one agent loop, has six steps, each kept in its own file:

- 0 Audit: `steps/00-audit.md`
- 1 Baseline: `steps/01-baseline.md`
- 2 Merge: `steps/02-merge.md`
- 3 Fold: `steps/03-fold.md`
- 4 Keep as a tool: `steps/04-as-tool.md`
- 5 Upkeep: `steps/05-upkeep.md`

Steps 2 to 4 repeat, once per row of the plan. Claude is told to read only the file for the step it is currently on.